Rosa administers her company's Slack workspace, where she has set how long a session lasts. While writing a setup guide for the Claude rollout, she drafts a line saying that the same time limit covers Claude.

That line should come out. An organization's Slack session-length policy is not enforced on Claude Tag, Claude's app in Slack, and session length enforcement isn't among the controls it offers.

What Claude Tag does control is who can use Claude. An Owner of the Claude organization opens **Claude's access > Channels > Slack** and uses the toggle under **Access** on the **Advanced** tab. It is labeled **Restrict to roles with Claude Tag access** on Enterprise and **Restrict to your organization** on Team, and it is off by default. The toggle decides who may use Claude, not how long a session runs.